If quicker output matters more than the bill, the Claude API has an option built for that priority. Output tokens per second go up by as much as 2.5x and answer quality stays the same, while token prices are double the standard rates. The option is fast mode. Because it increases spend, a team trying to reduce its Claude costs gains nothing from it on price.